**Where does `stop_reason` live for a Claude Managed Agents session? I need to tell a budget pause from a session that's waiting on the user.**

It lives in the session's events. The webhook body doesn't include `stop_reason`, and the session object has no such field, so retrieving the session won't reveal it either.

After a `session.status_idled` webhook, list the session's events and read `stop_reason` on the latest `session.status_idle` event. That webhook fires both when the agent awaits input and when the session pauses at its budget, which is why the lookup matters. If the value is `budget_reached`, further `user.message` events return a 400, and only changing or removing the budget resumes the session.